Each night a school district's registrar, Elena, receives a batch of student records. Some students are already in the main Databricks table and need their details refreshed, while others are new and need to be added. She would like one statement that does both.

That operation is an upsert, meaning update-or-insert. The `sql-queries` skill in Anthropic's data plugin lists it among the Delta Lake features of Databricks SQL and writes it as a merge:

```sql
MERGE INTO target USING source
ON target.id = source.id
WHEN MATCHED THEN UPDATE SET *
WHEN NOT MATCHED THEN INSERT *
```

Here `target` is the table being changed and `source` holds the incoming rows. The `ON` clause pairs rows by `id`. A row with a match triggers `UPDATE SET *`, and a row without one triggers `INSERT *`. Elena's main table plays the target and her nightly batch plays the source.